Proxies count among the networks that belong on an IP allowlist, next to data centers, CI systems, offices and VPNs. The allowlist is a beta control that limits covered requests for a Claude Platform or Claude Enterprise organization to trusted IP ranges. One kind of proxy calls for caution. When the address you add is a shared proxy, an attacker holding a leaked key or a stolen sign-in could potentially use it through that proxy.